The request succeeds and the amounts look right, yet a bus operator's Python script prints an empty route code on every line of its Claude spend report. The developer typed the label's name from memory when writing the lookup.

The route code is a project tag, reported by the Usage and Cost Analytics API (beta, header `analytics-usage-cost-2026-08-24`). Rows show a tag key in the spelling under which it is stored, so code that reads the value with another spelling finds nothing on any row. Printing one row reveals the spelling to use:

```python
print(row.tags)
```

If that prints `None` for every row, check whether the request groups by a tag at all. When neither a spelling mismatch nor a missing group-by explains the blanks, move on to the expected causes of some rows having no project or no tag value.